`'{type,text:content.#(type=="text").text,err:error.message}'` is the GJSON path that the interactive loop of Anthropic's `ant` CLI hands to `--transform` when streaming Claude Managed Agents session events (beta). It keeps the event's `type`, exposes the text content as `text`, and exposes `error.message` as `err`. Paired with `--format jsonl`, it makes each event arrive as a single line, ready for `jq` to read `.type`, `.text` or `.err`:

```sh
ant beta:sessions:events stream --session-id "$SID" \
  --transform '{type,text:content.#(type=="text").text,err:error.message}' --format jsonl
```